City parks staff book sports fields through Claude, and the developer's update has passed every check. Two sets of containers now run on the host. He wants the old set gone and plain `docker compose` commands pointed at the new one.

The final step of the no-gap Docker Compose change for an MCP tunnel in Claude Enterprise does both. It stops the first project's tunnel client, removes that project, and writes the new project's name to `.env` as `COMPOSE_PROJECT_NAME`. He runs it in the deployment directory, in the shell where `OLD` and `NEW` hold the two project names:

```bash
docker compose -p "${OLD:?}" stop tunnel-client && docker compose -p "${OLD:?}" down &&
  sed -i."${NEW:?}" '/^COMPOSE_PROJECT_NAME=/d' .env && rm ".env.$NEW" &&
  printf '\nCOMPOSE_PROJECT_NAME=%s\n' "$NEW" >> .env && unset OLD NEW
```

A stopping tunnel client gives open calls up to 60 seconds to end. Afterward, `docker compose ps` lists the new project's containers.